**Fewer webhooks than usual, and no errors**

During a busy launch, Arjun notices that his team's chat triage agent receives far fewer webhooks from its MCP server. The endpoint logs show no failures, and he cannot tell whether the channels are quiet or something is broken.

The MCP Events extension (SEP-3415, 2026-10-05) can answer this at the next `events/subscribe` refresh, if the server returns the optional `deliveryStatus` object:

```json
"deliveryStatus": {
  "active": true,
  "lastDeliveryAt": "2026-02-19T16:28:00Z",
  "lastError": null,
  "throttled": true,
  "retryAfterMs": 60000
}
```

The optional boolean `throttled: true` means that the server is rate-limiting outbound deliveries for this subscription. They are delayed and are not failing, so Arjun should not read the drop as inactivity or as an endpoint problem. The optional integer `retryAfterMs` is an advisory hint for how long throttling should last before normal delivery resumes.